**Individual spending caps after a plan change**

Kwame administers Claude for an engineering company that has just moved from the Team plan to Enterprise. He recalls that several people have individual caps on their spending, and he isn't sure those amounts still make sense for how the company now intends to use Claude.

These caps are per-user spend limits, and reviewing them is a recommended step after either a self-serve or a sales-assisted migration. Kwame should go to Organization settings > Usage and look through the per-user spend limits for all members, not just the ones he remembers. Where a limit is no longer appropriate for the Enterprise plan configuration, he has two choices: clear it or adjust it. Limits that still suit the new setup can stay as they are.